A developer at a wholesale distributor built a small remote server that exposes inventory lookups, and he wants buyers to reach it from Claude in Excel. The company signs in with Microsoft Entra ID and runs inference on Amazon Bedrock, which makes it a third-party (3P) deployment of the Claude for M365 add-in.

Connectors fit this need. In 3P, they use the remote MCP (Model Context Protocol) servers listed in `mcp_servers`, and those server URLs must be on the network allowlist. The add-in's task pane calls each server directly from the user's machine, so his server must allow CORS (cross-origin requests) for this origin:

```
https://pivot.claude.ai
```

His server uses OAuth sign-in, so the same applies to its authorization server as well.